**The `inference_geo` field in a Managed Agents model config**

`inference_geo` is an optional string in the `model` config object of a Claude Managed Agents agent, accepted by the beta Create Agent endpoint (`POST /v1/agents`). It sets the geographic region for model inference. When it is unset, requests fall through to the workspace's `default_inference_geo`. On update, `model` is replaced as a whole object, so leaving `inference_geo` out of the new object clears it.